**Rolling out `disableBrowserExternalNavigation` as our first Claude Code managed setting: any gotchas?**

*We've never deployed managed settings to these machines. I'm about to create some just to turn off external browsing in the desktop app. Anything else I should add?*

There are two things to handle. When a computer running the Claude Code desktop app gets no other Claude Code managed settings, set `parentSettingsBehavior` to `"merge"` in the managed settings you're creating, next to the browsing key:

```json
{
  "disableBrowserExternalNavigation": true,
  "parentSettingsBehavior": "merge"
}
```

The other catch concerns Windows. Creating a managed settings file there takes WSL sessions away from users until you, as the administrator, allow them. If any of your Windows developers work in WSL sessions, include that step in the rollout.